Two Claude models given the same level name may not think the same amount, even though both rank the levels identically. This matters when comparing Claude Fable 5.2 with another model or moving a workload onto it. The setting in question is effort, and Claude Fable 5.2 offers five values of it. The Claude API default, `high`, sits in the middle, with `low` and `medium` beneath it and `xhigh` and `max` above it.